Reusing an old Amazon S3 bucket for customer-owned storage in the Enterprise Frontier Safeguards (EFS) beta on Claude Platform requires clearing it first, down to earlier file versions. Its previous Transcripts, Safety Cases, and team responses can still be inside, and access to the bucket plus its key is enough to read them. They persist because deleting a storage destination leaves the bucket's contents untouched.